**Claude Enterprise plan features**

The Claude Enterprise plan includes SSO, SCIM, audit logs, custom retention, and dedicated support among its features. SSO is single sign-on, supported through SAML 2.0 and OIDC. SCIM, the System for Cross-domain Identity Management, enables automatic sync of users from an identity provider. Audit logs track user activity, conversation events, and admin changes. Custom retention lets the organization configure its data retention window.